Zip, Unit Conversion, Barcode, Excel Export and AI-Powered Extensions sit alongside Spreadsheet, Word Processing, Presentation and two PDF entries, legacy PDF and new PDF (CTP), in a single set of skills for headless .NET document automation. That coverage is what the Claude marketplace listing states for the plugin called DevExpress Office & PDF File API.